**The menu reviewer worked until slow pricing was added**

A catering company's menu builder has Claude consult a second model on complicated event menus. After the developer adds a slow supplier-pricing lookup that reports back later, the same requests start returning 400 errors.

The consultation is the advisor tool, and the lookup is an async tool on the Claude Messages API. The two are supported together on one condition. The advisor's `model` must support async tools if the request has any of these:

* the wait tool, which Claude calls to wait for a running call
* a running result, which reports a call still in progress
* a late result, which arrives in a later message

Otherwise, the request returns a 400 error. Declaring the wait tool is enough to trigger the rule, even before any price is looked up. The fix is to set the advisor's `model` to one that supports async tools.